**`stream=True`, `timeout` and the long-request `ValueError` (Anthropic Python SDK)**

`stream=True` and an overridden `timeout` each switch off a guard in the Anthropic Python SDK. That guard raises `ValueError` when a non-streaming Claude API request is expected to take longer than approximately 10 minutes. The `timeout` override works at either level, on the client or on the individual request.

```python
from anthropic import Anthropic

client = Anthropic()

stream = client.messages.create(
    max_tokens=1024,
    messages=[{"role": "user", "content": "Hello, Claude"}],
    model="claude-opus-5-6",
    stream=True,
)
```